**Will it quote prices to leads?**

The speed-to-lead skill in Anthropic's Small Business plugin tells Claude to give direction on price, not a figure. A number emailed under the owner's name becomes a commitment the prospect will hold them to, and pricing turns on things the model cannot see: access, unit age, what the crew finds. So "around USD 1,400 a month" is the bad example, and this is the good one:

```
Straight answer on pricing: it depends on unit age and access, but for a
portfolio that size it usually lands cheaper than per-building contracts.
```

Should a draft name a price anyway, it carries a flag in the digest, the owner's summary of inquiries and drafts, so the owner sees it before approving.